# Fact-Check Review: A Draft Description of Claude Pro

A writer submitted four sentences about the Claude Pro plan, Anthropic's paid chat plan for individuals. The reviewer's comments follow each one.

> "Pro gives you more usage per session than the Free plan, plus early access to new features."

**Accurate, but incomplete.** Both benefits are real. Add that Pro subscribers also get priority access to Claude during high-traffic periods.

> "With priority access, Claude is always available to Pro subscribers."

**Incorrect.** Anthropic does not guarantee uninterrupted service. It may also impose additional usage limits at its discretion, such as weekly and monthly caps or limits on model and feature usage, in order to manage capacity and ensure fair access to all users. Replace "always available" with "priority access during high-traffic periods."

> "Developers can use their Pro subscription for Claude API calls."

**Incorrect.** API usage through the Claude Console is not part of Pro. A person who wants Pro's features and the Claude API has to set up Console access and pay for API usage separately.

> "Contact Anthropic to request the current discount."

**Remove.** Anthropic has no standing discounts available upon request. It does run limited-time promotions from time to time, typically announced through official channels. A correct version would tell readers to follow Anthropic's official social media accounts or sign up for its newsletter to be notified of special offers.